Yuki, an engineering manager, wants a chart of which default permission mode and which model her company's Claude Code policy sets on each machine. The first chart works, but the second shows one useless bucket.

Both draw on `managed_settings.settings`, the redacted JSON that Claude Code v2.1.274 or later adds to the `claude_code.managed_settings_resolved` OpenTelemetry event when `OTEL_LOG_MANAGED_SETTINGS=1`. Redaction depends on the kind of value. Booleans, numbers, and strings that the settings schema limits to a fixed set of options pass through unchanged, which is why `permissions.defaultMode` is readable.

All other strings become `"[REDACTED]"`. That covers `model`, `apiKeyHelper`, every `env` value, every URL, and every command. Yuki can see that `model` is set, but not its value. Two proxy port settings are also hidden: `sandbox.network.httpProxyPort` and `sandbox.network.socksProxyPort` are exported as `"[REDACTED]"`.